**If I pass an empty list to `setting_sources` in the Claude Agent SDK, is my agent fully isolated from outside configuration?**

Not fully. Passing `[]` to `setting_sources` (Python) or `settingSources` (TypeScript) skips all three settings sources: user, project and local.

```python
options = ClaudeAgentOptions(
    setting_sources=[],
)
```

Some inputs load independently of that list, however, and managed policy is one of them. An empty list therefore keeps the user, project and local settings out of the session, but it doesn't stop managed policy from loading. The list also governs which CLAUDE.md files load, so consider that effect before you empty it.